**Questions and answers: how StubHub chose Claude**

*Who made the choice?*
StubHub, a large North American entertainment company that Anthropic's case study describes as the world's leading marketplace for live events. It uses Claude, by way of the Claude Platform, to answer ticketing support issues instantly.

*How was the decision reached?*
The team A/B tested multiple AI models, comparing them directly on key metrics. Timothy Addison, StubHub's Engineering Org Chief of Staff, said: "The decision to choose Claude was entirely data-driven. We tested multiple model providers side by side, and Claude consistently delivered the best results for case resolution rates and customer satisfaction scores."

*Which models were in the test?*
The case study names neither the competing providers nor the version of Claude that was tested, so the finding applies to StubHub's own comparison.

*What was StubHub looking for?*
Addison put it as follows: "We needed an AI model that could understand complex customer requests, pull the right information from our internal systems instantly, and deliver resolutions that match our human agents' quality."

*What distinguished Claude?*
Two abilities, according to the case study. One was understanding nuanced customer intent. The other was retrieving relevant internal policies and context in real time.

*How long did it take to launch something?*
StubHub released its first use case within six weeks. Addison said that the effort then became a continuous improvement loop of refining, expanding and optimizing, and that "the Anthropic team's support, expertise, and responsiveness helped us move quickly and confidently."